Marta runs a small print shop and wants to chase late invoices without treating every customer the same way. She wonders how a late payment from someone reliable ought to be handled. Anthropic's Small Business plugin, kept in the anthropics/knowledge-work-plugins repository, has an invoice-chase skill with a reference file on this case, titled "Gentle Reminder — Good Customer Example." Its made-up scenario is Acme Corp, with a USD 1,200 invoice that is 18 days past due, and Acme paid on time in 5 of 5 prior invoices. The example scores that customer `good-payer` and assigns a Gentle tone. For Marta, the worked case pairs a clean payment record with a soft reminder. The plugin does not provide financial, tax, legal or HR advice, and she should review its outputs before using them.